**Q: Our Zoom Rivet app is built and we're moving on to keeping it running. What should we do about restarts and new versions?**

The rivet-sdk skill in the partner-built Zoom plugin gives one piece of advice for each. For restarts, it advises persisting OAuth tokens and state so that restarts are stable; among Rivet's conditional client options there is one named `tokenStore`. For version upgrades, it advises a workflow built on the changelog plus TypeDoc. Both recommendations belong to "Operate and upgrade", the eighth and last step of the lifecycle that the skill lays out for a Rivet app.